A sound eval is the precondition for any meaningful comparison of models, prompts or configurations on the Claude API. An eval is a scored test suite, and when it is broken it does not stop producing numbers: the figures look confident and point in the wrong direction. In practice, the most surprising results usually turn out to be bugs in the eval rather than facts about the model, so the eval gets checked before its verdict is trusted.